**Where's the detail from my hillclimb run?**

*Running `/claude-api hillclimb` on my Claude app. Chat updates are tiny. Where are the full findings?*

Look in these two files:

```
report.html
narrative.md
```

The `/claude-api hillclimb` workflow, which improves a Claude-powered app in rounds against a fixed eval, writes its detailed findings there. The brief chat messages are deliberate. Expect about one concise update per round, covering what was run, the score, what comes next, and a path or link to open. The workflow also leaves out its internal bookkeeping, such as which step it is on or which files it is writing, unless you ask for it.